# Reference card: two Claude betas and the transport layer that carries them

An agent that monitors its replayed `thinking` blocks and also gains tools mid-conversation relies on two betas.

| Beta | What depends on it |
|---|---|
| `thinking-binding-controls-2026-08-01` | The response's `input_transformations` field, which reports dropped thinking. Without the beta, drops are silent, and seeing none does not show that the history is clean. |
| `mid-conversation-tool-changes-2026-07-01` | The `tool_addition` block, which announces a tool added partway through a conversation. |

The second beta matters because Claude checks that the conversation before a replayed thinking block is unchanged, and adding an entry to `tools` counts as a change. To introduce a file-reading tool, append it with `defer_loading: true` and announce it with `tool_addition`. This route requires that `tools` already contains a non-deferred tool. When it has none, add a regular tool in the same request that moves the file's text and deletes all earlier `thinking` and `redacted_thinking` blocks.

**Header form**, used by the Claude API, Claude Platform on AWS, Microsoft Foundry, Google Cloud and Claude in Amazon Bedrock (`bedrock-mantle` endpoints):

```
anthropic-beta: thinking-binding-controls-2026-08-01,mid-conversation-tool-changes-2026-07-01
```

Keep both names in that one header. Google Cloud honors only one `anthropic-beta` header.

**Body form**, used by Amazon Bedrock's InvokeModel API, which does not take betas from a header:

```json
"anthropic_beta": [
  "thinking-binding-controls-2026-08-01",
  "mid-conversation-tool-changes-2026-07-01"
]
```

Amazon Bedrock appears under both forms, so the transport layer must branch on the API in use and not on the cloud provider. These snippets show the format only. The names do not vary between platforms, but a given platform may not accept a given beta.